**`ANTHROPIC_DEFAULT_OPUS_MODEL` and the data retention change**

`ANTHROPIC_DEFAULT_OPUS_MODEL` is the variable that the Claude Code changelog names for staying on Opus 5.5 after version 2.1.354. That release changed the default Opus to one that requires data retention. The stated exception is an organization that is confirmed for zero data retention with that model. Anyone who would rather remain on Opus 5.5 than take the new default sets this variable.